**Q: Our staff set up recurring Cowork jobs that run in the cloud. Can I pull those runs through the Compliance API?**

Yes. The Compliance API's remote session list returns cloud runs of Cowork scheduled tasks. That coverage includes tasks that users create in the unified Claude experience.

The remote session endpoints are the read-only family that returns sessions running in the cloud in Anthropic-managed environments. They are available only to Claude Enterprise organizations, and you call them with a Compliance Access Key that has the `read:compliance_user_data` scope. An Admin API key (`sk-ant-admin01-...`) won't work and gets a 403 Forbidden response.